Users of a home-automation helper kept breaking their setups. The app asked Claude to fix a thermostat schedule, Claude replied with a corrected snippet, and people pasted it into the wrong spot of their configuration file. The developer wanted the fix to land in the file itself.

Claude Platform's text editor tool covers this. Anthropic defines its schema, so the developer writes no tool definition of her own beyond its type and name. With it, Claude can look at a text file, make a new one, or change an existing one, which turns advice into hands-on debugging, fixing and improving of code and other text documents.

She adds `{"type": "text_editor_20250728", "name": "str_replace_based_edit_tool"}` to the `tools` array of her Messages API request. Her app then carries out each file operation that Claude requests, since the tool runs client-side.